Aisha administers an Authorization Server that issues refresh tokens only when a client asks for them. Reviewing early-2026 logs for her company's Model Context Protocol (MCP) server, she sees that well-known AI tools never asked, and she wants to know whether her configuration was at fault.

SEP-2207, an MCP proposal created on 2026-02-04, described this pattern as part of its motivation. Major MCP clients, including Cursor, Claude and VS Code, were not explicitly requesting refresh tokens through the `offline_access` scope, because they did not know whether the Authorization Server supported, expected or required it. Under the proposal, a client that wants a refresh token may add that scope when the server's metadata lists `offline_access` in `scopes_supported`, so Aisha should check that field. The proposal is a historical record; the current MCP specification is authoritative.